A managing partner at a regional accounting practice wonders whether firms in her field are using language models for real client work or only experimenting. One documented case is Armanino, one of the largest accounting firms in the United States. According to Anthropic's Claude Platform customer case study, Armanino uses Claude through Amazon Bedrock, the AWS service where the firm deploys its AI applications, across its audit, tax and consulting practices. The case study names three aims: cutting down manual tasks, improving how the firm communicates with clients, and speeding up innovation. It says these improvements have let Armanino deliver faster and put more time into high-value items that benefit clients. For the partner, the example shows AI applied across all three service lines of a large firm.